Which Claude Enterprise MCP tunnels can go straight to the standard upgrade to a new release? One clear case is a tunnel on release 3.0.0 or later with no beta markers. An administrator confirms this in **Organization settings > Tunnels** by opening the tunnel's page and finding no **Beta** badge, no **Beta token**, and a section titled **Connect tokens**.